Developers on Go or Java who want a failed tool call to reach Claude in their own words must handle the failure inside the tool itself. A Go handler catches the error and returns a result instead of the error, and a Java tool function catches the exception and returns custom content. The reason lies in how the beta tool runner of those Claude API SDKs works: it converts an escaping Go error or Java exception into an `is_error: true` tool result, and interception before Claude receives it is not currently supported.